**Q: I assumed `$message->content` would already be my decoded data once I sent Claude a raw JSON schema from PHP. It isn't. Did the schema fail?**

Nothing failed. With structured outputs, the feature that makes Claude's reply match your schema, a raw-schema response carries its JSON as text inside a content block. The Claude PHP SDK leaves two steps to you. First locate the `\Anthropic\Messages\TextBlock` in `$message->content`, then decode its `text`.

```php
$textBlock = array_find($message->content, static fn ($block): bool => $block instanceof \Anthropic\Messages\TextBlock)
    ?? throw new \RuntimeException('Expected a text block in the response.');
$contact = json_decode($textBlock->text, associative: true);
var_dump($contact);
```

`array_find()` picks the block by its class, and the `?? throw` raises an exception when no text block turns up. Passing `associative: true` gives a PHP associative array, so a contact schema lets you read `$contact['email']` or the boolean `$contact['demo_requested']`.